**Four kinds of tool, four placeholders**

Four kinds of external tool can be connected to Anthropic's plugin for data analysis, and its files refer to each through a placeholder rather than a product name. A warehouse is written `~~data warehouse`, a notebook tool is `~~notebook`, a product analytics tool is `~~product analytics`, and a project tracker is `~~project tracker`. Each token means whichever tool of that kind the user has connected. These four connector categories belong to the Data Analyst plugin, and they are listed in `data/CONNECTORS.md` in the GitHub repository anthropics/knowledge-work-plugins.